A marketing automation agent runs several slow jobs at once. One of them ends by pointing Claude to other tools. The developer stripped those pointers to clear a 400 error from the Messages API, and now they never reach Claude.

The pointers are `tool_reference` blocks, which an async call's progress update or late result can't hold. Claude doesn't receive blocks removed from those results.

When Claude needs them, the developer turns that one call into an ordinary call. She ends the call, replaces its first result in `messages` with one final result containing only the `tool_reference` blocks, removes its late results, and drops any `user` message left empty. If `messages` then end with Claude's response, she adds a `user` message. The other jobs can stay async, and the wait tool stays in `tools`. These edits invalidate the prompt cache from the first edited message on.